Say a mobile team shares a Google Cloud project with other groups and calls Claude Models on Google Cloud (Anthropic managed). Its IAM roles were granted on the project, so every workspace there is available to it. To bound what this team spends, an administrator has to place it in a separate Google Cloud project and apply the limit to that project's Anthropic organization. Project-wide access is the reason a workspace spend limit falls short when used alone for a team.